A procurement analyst at a software company is drafting a budget for a new Claude Enterprise contract. Her spreadsheet has two rows: one kind of license for writers who chat with Claude, and another for engineers who need the coding tool.

She can merge the rows. Usage-based Claude Enterprise plans use one seat type, called the Enterprise seat. It is priced per user per month and billed annually, and it covers Claude on web, desktop and mobile as well as Claude Code. A writer and an engineer therefore hold the same kind of seat.

This single-seat model applies to all new Enterprise plans, with one exception. HIPAA-ready Enterprise organizations are provisioned with separate Chat and Chat + Claude Code seat types and aren't eligible for the single Enterprise seat billing model.